**`onRoomStatusChange` (Zoom Meeting SDK Web Client View)**

`onRoomStatusChange` is the breakout room status event of the Zoom Meeting SDK Web Client View, which renders a full-page Zoom meeting through the global `ZoomMtg` object. It is registered with `ZoomMtg.inMeetingServiceListener` and reports a numeric status: 2 means InProgress, 3 means Closing and 4 means Closed.

```javascript
ZoomMtg.inMeetingServiceListener('onRoomStatusChange', (data) => {
  // status: 2=InProgress, 3=Closing, 4=Closed
  console.log('Breakout room status:', data);
});
```